An analyst wants an agent that takes a question, researches it in depth over many steps, and delivers a completed slide deck. Jobs of this kind, along with agent sessions that go on for hours and analysis ending in a finished document or spreadsheet, call for the highest capability available. The Claude model to consider starting with is Claude Fable 5.2, which Anthropic built for demanding reasoning and long-horizon agentic work.